How long is data kept, how is personal data used when models are trained, and is a particular user's own data part of that training? People on Claude's Free, Pro and Max plans can find a separate article for each of these three questions. Anthropic files them together in the Consumers collection of the Anthropic Privacy Center (privacy.claude.com).